`client.beta.messages.create()` is the method in the Anthropic Python SDK that a Claude API request needs when it uses Skills, the packages of instructions, code and resources that give Claude specialized capabilities. The Claude Cookbook tutorial "Introduction to Claude Skills", published October 14, 2025, directs developers to this beta method and away from `client.messages.create()`. The reason is the `container` parameter, which lists the skills for a request and is available only in the beta API.

```python
response = client.beta.messages.create(
    model="claude-sonnet-4-6",
    max_tokens=4096,
    container={"skills": [{"type": "anthropic", "skill_id": "xlsx", "version": "latest"}]},
    tools=[{"type": "code_execution_20250825", "name": "code_execution"}],
    messages=[{"role": "user", "content": "Create an Excel file..."}],
    betas=["code-execution-2025-08-25", "files-api-2025-04-14", "skills-2025-10-02"],
)
```